**Automatic context compaction compared to a human support agent**

Automatic context compaction, in its SDK-based form (`compaction_control` in the Anthropic Python SDK, 0.74.1 or later), replaces an agent's conversation history with a summary and continues from there. The November 24, 2025 Claude Cookbook tutorial compared this to how human support agents work. They resolve a ticket, document it briefly in the system, close it and move to the next one. They do not keep every knowledge base article and full response draft open while working on new tickets. For Opus 4.6, the tutorial recommended server-side compaction.